The `input_schema` property of a strict tool, meaning a Claude API tool defined with `strict: true`, describes the arguments that Claude's tool inputs must follow. It is written in standard JSON Schema format, with some limitations. Strict tool use supports only a subset of JSON Schema, so a schema for a strict tool has to stay within that subset.